**`--model`, `ANTHROPIC_MODEL` and the `model` setting as session pins**

The `--model` flag, the `ANTHROPIC_MODEL` environment variable and the `model` setting are examples of ways to start a Claude Code session on a specific Sonnet or Opus version. On Amazon Bedrock and Google Cloud's Agent Platform, doing so pins that version as the session's default for the matching alias. The startup check then skips the built-in default that was replaced and shows no fallback notice. Before v2.1.211, the check still ran and could show a notice despite an explicitly configured session model.

```bash
# Amazon Bedrock
claude --model 'us.anthropic.claude-opus-4-8'
```